A communications manager at a regional furniture maker notices that drafts from her team's Claude conversations sound different depending on who asked for them. One colleague gets a formal tone, another gets something chatty, and neither matches how the company usually writes. She wants to know whether anything in the Claude Marketplace is aimed at this problem.

The Claude Marketplace on claude.com lists a plugin called Jasper, and its tagline names her concern directly: "Keep every Claude session on-brand." The listing sits at https://claude.com/marketplace/plugins/jasper and carries an "Add to Claude" link, which opens in a new tab. The listing describes the plugin as a way to bring Jasper's brand voices, audiences and style guides into Claude, which is the material her team's drafts currently lack.